**First project with Claude Managed Agents. I forgot to block a site before starting my session. Must I lose the conversation to fix that?**

You can keep the session. Managed Agents (in beta, header `managed-agents-2026-04-01`) lets you change the domain lists of `web_search` and `web_fetch` by updating the session's tools while the session is idle. The new `allowed_domains` or `blocked_domains` lists then apply for the rest of that session.

The API validates a session update that supplies `tools`, so the usual rules hold: one list per tool entry, 1 to 64 domains, and no empty list. If the entry already has `allowed_domains`, adding `blocked_domains` beside it is rejected with a 400 `invalid_request_error`. To remove a restriction altogether, omit the field or send `null`.